**Identical item text in `k12-check-for-understanding`**

The `k12-check-for-understanding` skill in Anthropic's anthropics/k12-teacher-skills repository produces a student HTML file and a teacher HTML file for each math check, and it requires the item text to be identical across the two. Prompts, answer choices and their order all match, and figures are included in the rule. Claude is told to "Write it once and reuse it", and the skill gives its reason: doing so "is what makes the handout safe to hand over unredacted."